**"Let end customers apply for zero data retention": the alternative path**

"Let end customers apply for zero data retention" is the Claude Platform process for companies whose own customers (end customers) apply to Anthropic directly for zero data retention (ZDR). It replaces the eligibility check that a company would otherwise run itself. A company uses this process if Anthropic has told it that its end customers apply directly, so the choice of path follows from what Anthropic has communicated.